**Walk me through the sequence after a customer types "I'd like a quote" in Anthropic's Claude car insurance chatbot example.**

The flow relies on tool use, where Claude requests an external tool and uses what comes back. First, Claude asks questions to determine quote eligibility, and it adapts those questions to the customer's responses. Next, Claude sends a request to use the quote generation API tool, along with the necessary information collected from the customer. Claude then receives the tool's response, synthesizes it into a natural reply, and presents the provided quote. Afterward it answers follow-up questions as needed, guides the customer to the next steps in the insurance process, and closes the conversation.